Priya, a frontend developer, noticed that the Claude Code chat panel in VS Code kept mangling a diff. She started drafting an email and hunting for a support address, not sure where bugs should go.

The Claude Code VS Code extension has a built-in way to report a bug. In the prompt box, where she types messages to Claude, Priya clicks `/`. That opens the command menu, and in it she clicks **Report a problem**. She then writes up what went wrong and submits the report.

This requires Claude Code v2.1.229 or later. The report goes to Anthropic only when she is signed in to Anthropic on a first-party connection; on a third-party provider, or without Anthropic credentials, nothing is sent. If her organization's policy turns product feedback off, **Report a problem** is missing from the menu.